For a status badge on an internal dashboard, Noor, a front-end designer, needs one color per stage that a job can be in, and she does not want to miss any. The Claude API's beta Environments reference gives the full set in `BetaWorkLeaseState`, the object describing a work item's lease as the server holds it. Its `state` field reports the current state of the work item as one of five strings:

```
"queued"
"starting"
"active"
"stopping"
"stopped"
```

Five colors cover the field. Noor keeps `"starting"` separate from `"active"`, and `"stopping"` separate from `"stopped"`, because the API reports each of them as a distinct value.